To make sure Claude always follows the configured permission policy in a third-party (3P) deployment of Claude Desktop, an administrator can take bypass permissions mode away from users. The 2026-09-04 release, v1.46388.1, introduced a single key that does this for Cowork tasks as well as Code sessions. That key is named `disableBypassPermissionsMode`.